A subtitle translation service tracks output tokens per film. Its developer listens for the last event of each stream, expecting the count and the reason the reply ended, and finds only an event type there.

In a Claude Messages API stream, that information travels in `message_delta`. This event carries message-level updates, and it contains both `stop_reason` (why the reply ended) and usage. In raw Server-Sent Events, it looks like this next to the closing `message_stop` event:

```
event: message_delta
data: {"type":"message_delta","delta":{"stop_reason":"end_turn"},"usage":{"output_tokens":12}}

event: message_stop
data: {"type":"message_stop"}
```

The handler should therefore match on `message_delta` and read `delta.stop_reason` and `usage.output_tokens`. A service that uses the TypeScript SDK can also await `stream.finalMessage()` and read `usage.output_tokens` and `stop_reason` from the complete message.